During a trial of an analytics agent, a finance operations manager keeps a list of dead ends: a table named in the notes no longer exists, one query is refused for lack of permission, and a status column holds a value nobody documented. She wants the agent's instructions to say what to do in each case.

Anthropic's warehouse analytics skill template, published in the June 3, 2026 article "How Anthropic enables self-service data analytics with Claude," reserves a spot for this. Its Troubleshooting Guide includes a section titled "When Information Is Missing," which covers four cases: missing tables, access denied, outdated docs and unknown enum values, meaning unrecognized entries in a field with a fixed set of values.

```markdown
### When Information Is Missing
- [missing tables / access denied / outdated docs / unknown enum values → what to do]
```

The line is a placeholder, so she writes her team's responses herself.